**Keeping Code Mode tool output out of a telemetry backend**

JavaScript that Claude writes in Claude Code's Code Mode (experimental, off by default) may read much more data than the part it returns to Claude. Decide before users turn the feature on whether those results belong in your OpenTelemetry backend. If they don't, five variables need to remain unset. The first is `OTEL_LOG_TOOL_CONTENT`. The rest are `OTEL_LOG_USER_PROMPTS`, `OTEL_LOG_ASSISTANT_RESPONSES`, `OTEL_LOG_RAW_API_BODIES` and `OTEL_LOG_TOOL_DETAILS`, because any one of them can carry parts of what the calls returned.